**Design note: cited answers in a product deployed on three clouds**

*Context.* Our document assistant ships to customers who host on AWS, Google Cloud or Microsoft Foundry. Each answer has to point back to the passage that supports it. Claude's citations feature does this: a request to the Messages API (Claude's request-and-response API) enables citations on a document, and the reply carries the passages behind each claim.

*Question.* Do we need a prompt-based fallback for a cloud or model that lacks the feature?

*Findings.*

- For AWS customers there are three ways in: Amazon Bedrock, Amazon Bedrock (bedrock-runtime) and Claude Platform on AWS. Each of them supports citations through the Messages API with all models.
- Google Cloud customers use Claude Models on Google Cloud, which comes in an Anthropic-managed and a Google-managed offering. Who manages the offering makes no difference here, because both list Messages API citations for all models.
- Microsoft Foundry customers are covered on the same terms: Messages API, all models.

The feature's status is stable on each of these platforms.

*Decision.* We build one citation path on the Messages API and drop the fallback. The configuration needs no list of citation-capable models, since support extends to every model.

*Why the fallback is not worth keeping.* Asking for direct quotes in a prompt spends output tokens on those quotes. The feature's `cited_text` field, which holds the quoted passage, does not count toward output tokens, so the built-in route might cost less.